**The instruction text appended to a `wait` answer**

Anthropic recommends an instruction for the case where a user message ends the hold on a `wait` call and a call stays running. With async tools on the Claude Messages API, the application adds a space and then this text to the end of the answer's `content`:

```text
If a message from the user follows that you have not answered and it needs a tool call, make that call now. Otherwise write your reply in a response with no call, even if you can only say that the work is still running. Do not call wait in that response.
```

One `user` message carries that answer, any late results, and the user's text last.